# Troubleshooting briefing: failures in Zoom's user-approved OAuth flows

This briefing draws on the OAuth flows guide in the partner-built Zoom plugin, kept in Anthropic's knowledge-work-plugins repository. It covers User Authorization OAuth, where a browser is redirected to Zoom and back, and the Device Authorization Flow, where a browserless device polls for tokens.

## User Authorization OAuth

**HTTP 403, "Invalid state parameter".** The guide's sample `/callback` route sends this when the `state` returned by Zoom is not the value held in `req.session.oauthState`. That value was generated at the start of the flow by `crypto.randomBytes(16).toString('hex')`. The guide lists the parameter as required for preventing CSRF (cross-site request forgery) attacks.

**HTTP 500, "Token exchange failed".** The same route sends this from its `catch` block if trading the authorization code for tokens throws an error. When the trade works, the route instead takes `access_token` and `refresh_token` from the response and stores them securely, encrypted, for that user.

Two warnings in the guide are worth checking while debugging:

- An authorization code expires in 5 minutes, so the exchange should happen immediately.
- The redirect URI has to match exactly. A trailing slash, the protocol and the port all count.

## Device Authorization Flow

A polling device receives one of four kinds of reply:

| Reply | What the device does |
|---|---|
| `authorization_pending` | Keeps polling |
| `slow_down` | Increases the interval between polls |
| `expired_token` | Restarts the flow |
| `access_token` and `refresh_token` | Treats the flow as successful |

Of the three error replies, only `expired_token` calls for beginning again; the other two continue the current attempt.